**Q: What happened to artifacts in Claude Code 2.1.281? The links under my prompt look different, and I'd like to know if pages can pull in outside scripts.**

Two things changed in that release. The session artifact links under the prompt were merged into a single footer pill, which shows either `⧉ name` or `⧉ N`. The pill opens `/artifacts`, and that list now puts the current session's artifacts first. On the script question, Claude Code 2.1.281 changed the Artifact tool to let Claude load scripts from unpkg.com in artifact pages. That entry names unpkg.com specifically as the newly permitted host.